**Admins and Reps in the LeanData MCP: A Comparison**

The Claude marketplace listing for the LeanData MCP, a plugin that connects Claude to LeanData Orchestration and Scheduling, lists capabilities separately for admins and for reps. The two lists overlap in subject where meetings are concerned, but they name different actions.

| Topic | What admins can do | What reps can do |
|---|---|---|
| Availability | Check live availability | Check their availability |
| Booking | Route and book meetings | Get their booking links |
| Existing meetings | Reassign meetings | Look up their meetings; reschedule or cancel a meeting |
| Credits | Approve credit requests | Request a credit for a no-show |
| Calendars and reporting | Find broken calendar connections; pull meeting metrics | None listed |

The credits row shows the two roles from opposite sides. Asking for a credit after a no-show appears among the rep capabilities, and approving credit requests appears among the admin's scheduling operations.

Management of BookIt users is listed only for admins. It covers three actions: inviting reps, changing their product access, and offboarding them from every pool. A pool's members are the reps among whom work is assigned, so offboarding reaches all of a rep's pools.

Across both roles, the listing states the same division of labor. Reasoning is Claude's part, and LeanData enforces the organization's rules and permissions throughout.